A developer at a recipe-publishing site has an agent reformatting thousands of draft posts on her own server. Since the commands run on her machine, she assumes nothing about each run is kept anywhere afterward, so she has written no cleanup step.

That assumption is wrong for self-hosted sandboxes, the beta Claude Managed Agents feature that runs tool calls on your own infrastructure. Sessions in Managed Agents are stateful resources, and a session's transcript persists until you delete it. If she wants old transcripts gone, she has to delete them.

The feature is also not eligible for zero data retention (ZDR). The one exception is self-hosted Managed Agents under Legacy ZDR. Self-hosted Managed Agents means running the whole service on your own infrastructure, which is a different setup from moving only the sandbox.